**Code review: a browser toolset declaration that the Claude API rejects**

A pull request adds the browser use tool to a Messages API request with this `tools` entry:

```json
{
  "type": "browser_toolset_20260801",
  "name": "browser",
  "strict": true,
  "defer_loading": true
}
```

Every field after `type` has to go. The browser use tool is a client toolset, a single entry that expands into member tools such as `navigate` and `screenshot`, which your application runs. Client toolset entries take no `name`, no `strict: true`, and no `defer_loading` on the entry itself. They also refuse `input_examples` and a code execution caller in `allowed_callers`. The corrected entry is:

```json
{ "type": "browser_toolset_20260801" }
```

If the author moves per-member settings into `configs`, four checks apply. Each key must be the name of a member. Each value may hold only `enabled` or `defer_loading`. All enabled members must agree on `defer_loading`. At least one member must remain enabled.

The rest of the request needs a look as well. The reviewer should confirm that it doesn't send the `fine-grained-tool-streaming-2025-05-14` beta header, that `tool_choice` isn't of type `tool` naming `browser` or one of its members, and that `tools` holds neither a second browser toolset entry nor another tool called `browser`. The `model` must be one that supports the toolset, such as `claude-opus-5-5` or `claude-sonnet-5-5`.

All of these mistakes surface the same way. The API checks the toolset entry, along with the member `tool_use` and `tool_result` blocks in the conversation, before Claude runs, and it answers any violation with an `invalid_request_error`.